**Every code exchange is refused and no customer is billed**

The last step of linking in Linked billing (beta) trades a one-time code for a connection to the customer's Claude organization. If `auth.claude.com` rejects all such exchanges and billing as the app has halted entirely, look at the app's page in the Claude Console. A notice that the service account no longer exists, shown with a **Delete app** button, means that the operator service account was archived. The app can be kept. Both failures last until a new operator service account is in place.